**Can one subagent in my Claude Agent SDK app run on a different model from the main agent? What values work?**

Yes, through the optional `model` field of its `AgentDefinition`, which overrides the model for that agent. It accepts an alias such as `'fable'`, `'opus'`, `'sonnet'`, `'haiku'` or `'inherit'`, or a full model ID.

```python
from claude_agent_sdk import AgentDefinition

reviewer = AgentDefinition(
    description="Expert code review specialist.",
    prompt="You are a code review specialist.",
    model="sonnet",
)
```

Setting `'inherit'` and omitting the field are defined differently. `'inherit'` uses the model of the agent that spawned this one. With `model` omitted, Claude Code picks the model according to its subagent model order. Write `'inherit'` when the subagent should match its spawner.